"Troubleshooting" is the title of the Enterprise Frontier Safeguards (EFS) help page written for companies that serve Claude to their own customers. Its coverage spans refused changes, missing controls, and error codes. It's a companion to the instructions for getting EFS, which is in beta, for an internal organization, meaning the separate organization that holds the staff's own use of Claude. Find it at https://platform.claude.com/docs/en/manage-claude/enterprise-frontier-safeguards/platforms-troubleshooting.